An empty `contents` array is a forbidden reply for a non-existent resource in the Model Context Protocol (MCP), according to SEP-2164 (created 2026-01-28, Final). The proposal says that servers MUST NOT return one in that case, because the empty array is ambiguous. It could describe a resource that exists and has no content, or a resource that is not there at all. The required reply is a JSON-RPC error with code `-32602` (Invalid Params). The current MCP specification remains the authority on requirements.